US-only inference pricing, the 1.1x multiplier on Claude 4.6 and later models, covers some Claude platforms and not others:

| Platform | Pricing for US-only or regional inference |
| --- | --- |
| Claude API (first-party) | 1.1x with `inference_geo: "us"` |
| Claude Platform on AWS | 1.1x with `inference_geo: "us"` |
| Claude Models on Google Cloud (Anthropic managed) | 1.1x with `inference_geo: "us"` |
| Claude in Microsoft Foundry | 1.1x for Azure-hosted US Data Zone Standard deployments |
| Claude Models on Google Cloud (Google managed) | Own regional pricing |
| Amazon Bedrock | Own regional pricing |

The last two are partner-operated platforms.